Developers at a media company have many MCP tools connected to Claude Code and complain that all of them load upfront. The administrator recalls that their LLM gateway filters out request fields and header values it doesn't know.

The feature they're missing is MCP tool search, and it depends on what the gateway passes along. Claude Code expects the gateway to forward three things together:

* The `defer_loading` tool fields
* The `tool_reference` blocks
* The `anthropic-beta` value that goes with them

The administrator should let all three through. Claude Code v2.1.305 or later does resend a request without those fields and blocks after a `400` or `422` that names tool search or whose cause it doesn't recognize, but that retry only keeps requests working with tools loaded upfront. It doesn't provide tool search itself.